Half of a greenhouse-monitoring company's code runs in a cluster, and the rest sits on rented virtual machines and one physical box beside the irrigation controls. The developers want all of it to ask Claude for watering advice using the Idira identities it already has, without a different login scheme per location.

Workload Identity Federation (WIF) covers all three. Idira Secure Workload Access (SWA) issues each workload a JWT-SVID, a short-lived JSON Web Token carrying its SPIFFE ID. The workload hands that JWT-SVID over through WIF and receives an Anthropic access token in exchange, and this exchange is how it gets to call the Claude API.

The deciding condition is the SWA Agent. The exchange works wherever the agent runs, which includes Kubernetes pods, virtual machines (VMs), and bare-metal hosts.